**`CLAUDE_CODE_OPUS_4_6_FAST_MODE_OVERRIDE`**

`CLAUDE_CODE_OPUS_4_6_FAST_MODE_OVERRIDE` was a Claude Code environment variable deprecated in version 2.1.154 on May 28, 2026. Version 2.1.160, released June 2, 2026, removed it, leaving the variable a no-op with no effect when set. The replacement for using fast mode on Opus 4.6 was to switch models first and then turn fast mode on:

```text
/model claude-opus-4-6[1m]
/fast on
```